**Late results and first results in one `user` message**

Late results are the outcomes of background tool calls that finish after their first answer was sent. In a Claude async tool loop on the Messages API, any late results that are ready go in the same `user` message as the answers to Claude's newest calls. Anthropic's Python example lists the first results, one for each new call, ahead of the late ones:

```python
add_response(response.content)
add_results([*first_results, *late_results])
```

`add_response` stores Claude's message, and `add_results` writes the combined list to `messages` as `user` content.